**Getting editable charts to go with a Claude report**

A user may want charts they can modify themselves while still drawing on the numbers in a finished sales report. In Claude.ai, the way to get them is to ask Claude for a second file in addition to the report document. Its visualizations can be edited and point back to the data the document presents. This second file is called a companion spreadsheet, and Claude makes it on request.